**Q: One of our monitors went off all week and nobody ever had to do anything about it. What does Claude's handoff report do with a case like that?**

Under the `oncall-handoff` template in Anthropic's claude-tag-oncall plugin, a monitor that fired repeatedly with nothing actionable gets a proposal in the Verdict column of the alerts table, not a section of its own. The proposal is to tune it to a stated value, re-route it, convert it to a ticket, or delete it.

Each proposal is also labeled by kind: **coverage** (a human noticed something no rule watched), **late** (the rule fired long after onset), or **noise** (fired repeatedly, ignored). The postmortem skill uses this same taxonomy for detection gaps.